Attribution of Claude usage prefers an identity over a credential. If a user or a service account is behind a request, the beta Usage and Cost Analytics API credits the tokens and cost to that user or account. Organizations that reach Claude through their cloud platform can also see usage credited to an AWS or Google Cloud principal, called a federated cloud identity. With none of the three present, the credit goes to the API key itself. The dimension that carries the result of this choice is `actor`.